**Knowing which edit moved the score**

Put several unrelated edits to a Claude-powered app into a single eval round and attribution is lost both ways: a gain can't be credited to a specific edit, and a drop gives no clue about what to undo. This mistake is called untracked bundling. What counts is the number of hypotheses, so a patch spanning multiple places is fine if it tests one explanation of the failures. The remedy is one idea per round.